When Claude can't open a particular website in Chat or Cowork after a move from Claude Enterprise, the host may not be one the admin allowed, because fetch is limited to those hosts. Search can look different too. An organization on Amazon Bedrock has no native search and needs an added search provider, while Microsoft Foundry and Google Cloud supply it natively. That is how web search and fetch behave in Claude Desktop on 3P, Claude Desktop on a third-party provider.